A deployment role that sets up and edits Claude Managed Agents webhooks on Claude Platform on AWS calls `POST /v1/webhooks` and `POST /v1/webhooks/{id}`, so its IAM policy needs `CreateWebhook` and `UpdateWebhook`. Looking webhooks up takes `ListWebhooks` for `GET /v1/webhooks` and `GetWebhook` for `GET /v1/webhooks/{id}`, and `DELETE /v1/webhooks/{id}` takes `DeleteWebhook`. Each call shows up in CloudTrail as a Management event. None of those five actions authorizes `POST /v1/webhooks/{id}/regenerate_signing_secret`; that Management-event route belongs to `RotateWebhookSecret`.